On first use of Claude's side panel in Chrome, Claude keeps working continuously, checks every action for safety, and stops to ask only when something requires the user's approval. That starting behavior in the Claude in Chrome extension, available on paid plans, is the mode named "Automatically approve." A person who picks another mode doesn't need to repeat the change, because the panel remembers the selection in later sessions.